Every night, a coding-education platform grades thousands of student submissions, and the feedback only has to be ready by morning. The developer is deciding which Claude Opus version to use and wants the cost of each.

The Message Batches API fits overnight grading: it handles many Messages requests asynchronously at 50 percent of standard prices. Among the following Opus models there are two batch price levels, quoted per MTok (million tokens).

Claude Opus 5.6 and Claude Opus 5.5 cost $2 / MTok for input and $10 / MTok for output. Claude Opus 5, Opus 4.8, Opus 4.7, Opus 4.6 and Opus 4.5 cost $2.50 / MTok for input and $12.50 / MTok for output.

A night with 10 million input tokens and 1 million output tokens comes to $30 on Claude Opus 5.6 and $37.50 on Claude Opus 4.8.